Under the Specialized Access level of Anthropic's Cyber Verification Program, the Government Entities provision accepts a FISMA Authority to Operate only together with a specific assessment. That assessment must be annual, independent, performed by an Inspector General, and made against NIST SP 800-53. With it, the Authority to Operate satisfies the Managed Devices and Malware Protection, Background Checks, and Incident Procedure requirements. An equivalent national scheme is the alternative route, and all other requirements apply in either case.